**What an ID token from a refresh contains when signing in with Claude**

Signing in with Claude is a Beta Service, so its endpoints, parameters and behavior can change. Its flow and its ID token, a signed JWT that identifies the person, follow OpenID Connect Core 1.0, and its discovery document follows OpenID Connect Discovery 1.0. Two exceptions are known. ID tokens are signed with ES256 by default, whereas OpenID Connect defaults to RS256, and an app has no way to require a new sign-in. Pushed authorization requests (RFC 9126) are optional.

An app that holds a refresh token can send a token request with `grant_type` set to `refresh_token`. When the scopes of that refresh include `openid`, the response carries a new ID token. The token keeps the `sub` from sign-in, which is the stable identifier for the person's Claude account within the app. Four claims are missing from it: `nonce`, `auth_time`, `email_verified` and `amr`. Validation code must therefore skip the `nonce` check for this token.

The `email` scope adds one subtlety. A refresh whose scopes include `email` returns the address that the account has now. Since `email_verified` is never present after a refresh, its absence says nothing about whether the address is verified.

The app fills that gap with its own record. At every sign-in, it saves the address along with whether the ID token included `email_verified`. After a refresh, it compares the returned address with the saved one. A matching address gets the same treatment that it got at sign-in, and a changed address counts as unverified.